**View memory files**

**View memory files** opens the notes Claude Tag has saved in Slack work so they can be deleted. It appears, when listed, in the **⋯** menu of a workspace's page opened from the **Channels** tab, or of a channel's page if that channel has memory of its own. Pick a file and select **Delete**; deleting requires the Owner role. Telling Claude in the channel to forget an entry also works. Earlier versions of the memory remain stored until that workspace's or channel's scope data is deleted.